**`--mcp-config` exceptions under `disableSideloadFlags`**

`disableSideloadFlags`, the managed Claude Code setting (v2.1.193 or later) that rejects flags such as `--mcp-config` at startup, leaves two routes open for applications. A `--mcp-config` whose servers are all in-process `type: "sdk"` entries is still accepted, which keeps the VS Code extension working. For an app such as Xcode that starts Claude Code, an administrator lists the app's MCP server in the managed `allowedMcpConfigFlagServers` setting.